**Claude API: my guidance gets treated as injected text. How do I deliver it properly?**

*Guidance currently rides along in the tool output. Options?*

You have two. The first is a `user` turn placed after the `tool_result` block, which is the block holding the tool's output. The second is a mid-conversation system message, available only on supported models. Either way, take the instructions out of the tool result, since Claude is trained to treat instructions there as potentially untrusted third-party content.

One case needs care. If a server tool is still waiting to run and the previous `stop_reason` was `tool_use`, content after the `tool_result` blocks triggers the error `was found without a corresponding ... block`. For that request, send only the `tool_result` blocks, one for each client `tool_use` block.